**Support reply: "I was charged for half an answer, and nothing threw an error"**

Thanks for sending the details of your Claude Messages API request. The last `message_delta` event in your capture has `stop_reason` set to `"refusal"`, which means that a safety classifier stopped the response while it was streaming. This is called a streaming refusal, and it accounts for each thing you noticed.

Your error handler stayed silent because no error event is sent. A refused stream shuts down like any other: `message_delta` delivers the stop reason, and `message_stop` comes after it. Nothing earlier in the stream announces the refusal, so the end of the stream is the place to look.

The unfinished paragraph remained in your chat window because the API does not alter events that it has already delivered. Clearing it is your app's job. When the stream finishes, read the stop reason, and if it is `"refusal"`, swap the partial text for a message to the user.

As for the charge, a refusal that lands partway through a stream is billed for the input and for whatever output was produced up to the stop. A refusal that comes before any output is a separate case, covered under refusals and fallback pricing.

You also asked whether users could get an answer in place of a notice. They can if you continue on another model. Server-side fallback performs the retry within the API, and client-side fallback performs it in the SDK. Check which model you call first: Claude Haiku 5.5 has no server-side fallback, and client-side fallback on that model retries only some of the refusals that occur in a stream.